During code review on a real-estate listing generator, Lucía leaves a comment beside the model string: "Does this name always point to one fixed version, or can it move?" The author copied `claude-sonnet-5-5` from another project and cannot say. Guessing from the shape of the string would settle nothing.

The explanation is on Claude Platform's "Model IDs and versioning" page, https://platform.claude.com/docs/en/about-claude/models/model-ids-and-versions. It describes how model IDs, aliases and pinned snapshots work, which are the three terms Lucía and the author need for their discussion.

They should read it with their platform in mind, because the ID for Claude Sonnet 5.5 differs by platform. It is `claude-sonnet-5-5` on the Claude API, `anthropic.claude-sonnet-5-5` on Amazon Bedrock, and `global.anthropic.claude-sonnet-5-5` on Amazon Bedrock (bedrock-runtime).